Nearly everyone in a middle school class aced the closing question on proportional relationships, yet the next day many students called every straight-line graph proportional. Their teacher wants a final question that would have caught this.

The `k12-lesson-plan-creation` skill, in Anthropic's k12-teacher-skills repository, picks a math exit ticket with what it calls the misconception test: a student who holds the lesson's primary anticipated misconception must get the exit ticket wrong. If that student would get it right, the item is an affirming instance and is swapped for the discriminating one.

Two patterns are spelled out. A lesson distinguishing X from not-X exits on the not-X case, and a lesson fixing a placement habit exits where that habit produces a wrong answer. For proportionality, the skill gives a linear-but-not-proportional relationship as the structurally hardest case.